**A sideways, blurry street sign**

Claude Sonnet 5.6 reports a street name that does not appear on a photographed sign, and the photo turns out to be fuzzy and turned on its side. Rotation and low quality are known triggers for mistakes and hallucination, as is a size below 200 pixels. Supplying an upright, sharp version comes first, followed by trying prompt engineering techniques. Should the error remain, the claude.ai thumbs up/down control or the support team (support.claude.com) is the next stop. The underlying issue is the accuracy limitation of Claude vision.